Conversation history in a Claude Managed Agents session is sometimes summarized to make it fit the context, and a client can detect the moment this happens from the session's events. The amount that was squeezed can be judged from the `pre_compaction_tokens` field that the notification includes. The event type to watch for is `agent.thread_context_compacted`.